**Idea-generation on contrarian and short ideas**

The idea-generation skill in Anthropic's anthropics/financial-services repository sets a condition on two kinds of idea. Contrarian ideas need a catalyst, because in the skill's words "being early without a catalyst is the same as being wrong". Short ideas, which bet on a stock falling, need higher conviction, since timing is harder and the risk is asymmetric.